Tomás is an engineer choosing a model for his company's assistant, which must juggle meetings and follow rules that users write in ordinary sentences. He would like to know how another team building similar agents made its decision.

Lindy, an AI agent platform, chose Claude as its default model after extensive evaluation, implementing Claude Sonnet 3.5 in that role. Luiz Scheidegger, Lindy's Head of Engineering, gave the reason: "Claude models simply performed better in our evals and use cases." Evals are the tests a team runs to compare models. He said the Claude models were better able to navigate ambiguity in large context windows, the span of text a model reads at once, and made better tool calls in complex workflows such as calendar management and natural language conditions. These are Lindy's findings on Lindy's own tests, reported in Anthropic's case study.